**Do I need a lookup call before retrying plugin creation?**

*For versions I list and compare. What's the equivalent pre-check when Create a plugin dies with a `5xx` in the Claude Platform Plugins API?*

The resend does that job. Send the same Create a plugin request again and treat its response as the check. This works because a marketplace normally holds only one plugin with a given name: if your first attempt stored the plugin, the second runs into `409 plugin_name_taken`, and if the second succeeds, the first almost certainly stored nothing. One exception: a `503` with `error_code: "registration_pending"` means the plugin was created. Don't resend the create then; upload the files as a version of `details.plugin_id`.